The owner of a small bakery spends Sunday evenings retyping figures from a wholesaler's PDF tables into a spreadsheet. Claude's code execution and file creation feature, available on every plan from Free to Enterprise, can do that job. She uploads the PDF and writes:

```
Extract all the data from this PDF into an Excel spreadsheet and create a summary chart.
```

Claude pulls the data from tables or forms, organizes it as a spreadsheet and adds visualizations.

Two related workflows fit her business as well. She can describe a monthly budget tracker and receive an Excel model with working formulas, formatting and charts. She can also upload her sales CSV and request a quarterly report with trend analysis and recommendations, which Claude delivers as a formatted Word document or PDF with charts and insights. File creation consumes more of her usage limit than normal chats.